For a report-generation tool, a developer wrote a long chain of if-statements that decides when to save a file and when to run a shell command. Every new kind of request breaks it.

Claude Managed Agents (beta) removes the need for that routing. In its agent loop, Claude determines which tools to use based on the user's message. The resulting tool calls, such as file writes and bash commands, run inside a sandbox that the service provisions. The developer declares the available tools with the Python SDK:

```python
from anthropic import Anthropic

client = Anthropic()

agent = client.beta.agents.create(
    name="Report Builder",
    model="claude-opus-5-6",
    system="You write and run scripts that produce reports.",
    tools=[
        {
            "type": "agent_toolset_20260401",
            "configs": [
                {"name": "web_search", "enabled": False},
                {"name": "web_fetch", "enabled": False},
            ],
        },
    ],
)
```

The `agent_toolset_20260401` type enables the prebuilt tools, including bash and file operations. Web search and web fetch are disabled here because these reports don't use the web.